**Why was this vulnerability closed, and by whom?**

Sam joined a security team and found old tickets closed with no explanation. He has had to re-investigate several of them and wants future reviewers spared the same work.

Claude Security, a beta capability in Claude.ai for Claude Enterprise accounts, records triage decisions on the finding itself. Sam can mark a finding as fixed, or dismiss it as a false positive, an accepted risk, a duplicate, or for another reason.

Each time, he should pick the reason and add a triage note. That creates an audit trail and gives later reviewers context. The notes have a second reader: Claude reads the notes on dismissed findings and uses them for the Project.

Every finding also keeps a History showing who changed it and when, for audit and compliance.